`downloads.claude.ai` is the host from which Claude Desktop, when connected to Claude for Government, downloads two components. One is the agent helper, required by Chat, Cowork, and Code alike. The other is the Cowork workspace, required by Cowork tasks and by Advanced file analysis in Chat. The app downloads each component whenever the device does not already have the version that the app needs. Both are included in the offline installer.